`MCP-Protocol-Version` is an HTTP header that states which Model Context Protocol (MCP) version a request uses. On the Streamable HTTP transport, revision 2026-07-28, every POST request to the MCP endpoint, the single path where the server accepts messages, MUST include it. A client speaking that revision sends:

```http
MCP-Protocol-Version: 2026-07-28
```